How much stuff has a meal-kit company accumulated on Claude Platform on AWS? A developer writes an inventory script that walks through each kind of resource and counts entries, and now has to spell out its AWS permissions.

Each route maps to an IAM action in the `aws-external-anthropic` namespace. A `GET` on each of these collection routes takes a `List` action with a plural noun:

```text
/v1/models            ListModels
/v1/files             ListFiles
/v1/skills            ListSkills
/v1/messages/batches  ListBatchInferences
/v1/user_profiles     ListUserProfiles
/v1/agents            ListAgents
/v1/sessions          ListSessions
```

The batch action is the least obvious name: it is `ListBatchInferences`, not a name built on the word "batches". Agents and sessions belong to Claude Managed Agents. CloudTrail classifies all seven calls as Data events, its category for high-volume, data-plane operations, so the script's activity will not show up among Management events.